A freelance Python developer, Hana, already pays for a Claude Pro subscription. She has put off trying Claude Code in PyCharm because she believes that she must first generate a secret token and paste it into the editor's settings.

No API key is required. Claude Code in JetBrains IDEs such as PyCharm works with any paid Claude subscription, meaning Pro, Max, Ultra, Team or Enterprise, and it also works with a Claude Console account. Hana's Pro plan qualifies. After installing the Claude Code CLI and the Claude Code plugin from the JetBrains Marketplace, she opens the IDE's integrated terminal and runs:

```bash
claude
```

The first time she runs `claude`, Claude Code prompts her to log in, and she signs in with the account that holds her subscription.